# Reading the by-project table of a Receipts report

The Receipts plugin for Claude Code ships with a sample receipt whose projects and numbers are invented, rendered from a synthetic corpus and not from anyone's real usage. Its by-project table shows three kinds of row.

| Row | Share of spend |
|---|---|
| Research and investigation (no project) | 53% |
| acme-api | 29% |
| acme-web | 10% |
| billing-service | 5% |
| infra-terraform | 3% |
| ~/notes | 1% |

**Repositories.** Receipts identifies git repos by running `git rev-parse` in every directory mentioned in the session history. Inside each repo it finds, it reads `user.email` and runs `git log`. The email stays on the machine, where it is used to match commit authorship, and it is never sent.

**Plain directories.** Work outside a repo takes the name of its directory, as `~/notes` does in the sample.

**No project.** Sessions that touched no files at all appear as *Research & investigation (no project)*. Web searches, chat tools and dashboards fall here. The README notes that for a lot of people this is the biggest row, and it is the biggest in the sample too.

Producing the report takes a few seconds by the README's estimate, roughly 1 second when covering a week and 5 seconds when covering a year.